**Earlier Claude sign-ins receive the new algorithm after a switch**

Suppose a person signed in to an app through the sign-in with Claude beta while its ID tokens used ES256, and the developer later switched the app to RS256 in the Claude Console. Once the change is in effect, that person's next refreshed ID token arrives signed with RS256. The date of the original sign-in doesn't fix the algorithm, because refreshes are governed by the app's current signing algorithm setting.